A row that arrives through any CMMS connector is labeled `cmms` in the claude-for-manufacturing plugin's consolidated dataset, though `limble` is still accepted from earlier versions. Four labels cover exports: `mes_export`, `historian_export`, `qms_export` and `planning_export`. The remaining three are `netsuite`, `infor_m3` and `manual`. Each row must carry one such label to show which system it originated in, and the column that holds it is `source_system`.